**We're retiring an old support agent on Claude Managed Agents, but about a dozen conversations with it are still open. Do we have to wait until they wrap up?**

No waiting is needed for their sake. After ArchiveAgent, sessions that already use the agent continue, while new sessions cannot reference it.

```
POST /v1/agents/{agent_id}/archive
anthropic-beta: managed-agents-2026-04-01
```

Before you send that, point whatever code creates sessions at a replacement agent, because the archived one will no longer be usable there. Also be sure of the decision: archiving makes the agent read-only, archived is the terminal state, and no unarchive operation exists. The header above is required because Managed Agents is a beta feature; the Python and TypeScript method `client.beta.agents.archive` sets it automatically.